**Using a Claude subscription for GitHub Actions runs**

To have workflow runs draw on your Claude subscription, authenticate with an OAuth token in place of an API key. Running `claude setup-token` generates the token. Add it to the repository's GitHub Secrets, since tokens must never be committed, and pass it to the Claude Code GitHub Action through the `claude_code_oauth_token` input. This example assumes you named the secret `CLAUDE_CODE_OAUTH_TOKEN`:

```yaml
- uses: anthropics/claude-code-action@v1
  with:
    claude_code_oauth_token: ${{ secrets.CLAUDE_CODE_OAUTH_TOKEN }}
```